**Q: When a conversation gets too large to send, I catch `terminal_reason` `"image_error"`. That branch stopped firing. What replaced it?**

Version 0.3.229 of the Claude Agent SDK for TypeScript changed the reported reason. A conversation whose messages alone exceed the API's 32 MB limit now ends the turn with `terminal_reason` `"api_error"` instead of `"image_error"`.

To recognize this specific failure, check the `error_details` on `StopFailure`, which reads `"request_body_over_limit: …"`. Move your oversized-conversation handling to the `"api_error"` branch and look for the `request_body_over_limit` prefix. The change covers the case where the messages by themselves are over 32 MB.